**If Unblocked pulls from our chat, tickets and docs, I take it that it respects the access rules we've already configured in those tools?**

Yes, that is what Unblocked says. Its Claude marketplace listing states that it enforces the permissions a team has already set in each tool. Permission enforcement is one of three things that Unblocked says it does to give coding agents organizational understanding, meaning knowledge beyond the code itself, such as what a ticket decided. The other two are connecting scattered context and reconciling conflicts between sources. The context that it connects comes from code, messaging platforms, issue trackers, documentation, and product and production data.